Writing the correct key for a Claude Code plugin in a settings file means knowing which file supplies the text before the `@`. If you installed the plugin from a marketplace, copy its entry name out of `marketplace.json`. If you loaded it for the session with something like `--plugin-dir`, or saved it under `~/.claude/skills/` or `.claude/skills/`, use the manifest's `name` field. Those last two cases produce ids ending in `@inline` and `@skills-dir`.